**Changing a Claude Code setting for one session only**

To try a different value temporarily while leaving the files on disk untouched, supply the JSON when you launch Claude Code. The value beats user, shared project, and project local settings, though an organization's managed settings still win over it. It disappears when the session ends. The mechanism is the `--settings` flag; for example, `claude --settings '{"spinnerTipsEnabled": true}'` brings back the tips under the spinner for that run alone.